A developer at a Claude Enterprise organization who wanted to script Claude Tag settings for Slack had to involve the primary owner first. That person was the one to create an Admin API key in claude.ai and give it the `write:claude_tag` or `read:claude_tag` scope. The key was the credential for the Claude Tag API, which entered beta on October 23, 2026 and was not offered to Claude Platform (Claude Console) organizations.